**Evidence that your harness notices an edited conversation**

You need proof that a harness catches edits that invalidate Claude's preserved thinking. Run a session through your own code against a supporting model, say `claude-sonnet-5-5`, with every Claude API request carrying `"drop_block"` as its `prefix_mismatch_behavior` and the beta header `thinking-binding-controls-2026-08-01`. Look for a `thinking` block in response one. Count nothing as a failure except the reason `prefix_binding_mismatch`. Next, alter the conversation intentionally, perhaps by adding a `system` prompt on the third request only. The thinking blocks positioned after your alteration should then appear in `input_transformations`. Those five moves make up a prefix check test that can fail.